**Questions from a public-sector applicant for Enterprise Frontier Safeguards**

These answers concern a government agency or university applying for Enterprise Frontier Safeguards (EFS), a beta program requiring Anthropic's approval, from Claude Platform on AWS or Claude Models on Google Cloud (Anthropic managed).

*How do we reach the application?*
Start in the Claude Console, because sign-in to the Verification Portal, Anthropic's program application site, works only from there. On the Grants or Programs page, click **Open Verification Portal**, then **Apply** on the **Enterprise Frontier Safeguards** card, then **Start application**.

*What do we provide that companies don't?*
A public body points to a government web page that names it. A private university gives an accreditation ID. A public university gives both.

*What can we leave blank?*
Public bodies may skip the finance figure, majority owner and registration details. Public universities may skip the finance figure, majority owner and registration number. Private universities may skip the registration number.

*Does a government-controlled lab still register?*
Yes. A government-owned or controlled lab, enterprise or fund, like any separate legal entity, supplies registration details.

*The portal wants a business check from our agency. Should we start?*
Ask your account team or Anthropic support before beginning it.

*How do we learn the result?*
Anthropic emails it, but on these two platforms the message might not arrive, so check the portal. **Approved** with **Finish setup** sends you to setup. **You're approved** with **Set up organizations** means the EFS terms aren't open to you, and EFS requires **Contact support**. **Setup isn't open for this organization yet** also calls for **Contact support**: you're approved, but the organization can't accept the terms. **Not eligible yet** signals a declined or ended approval. Click **Apply again** once any stated time arrives, or **Contact support** if none is shown.